**Turn-by-turn trace: a spreadsheet agent on Claude Sonnet 5.5**

This trace follows a Claude API tool loop, in which Claude requests a tool and the application returns the output as `tool_result` blocks in a user message.

**Round 1.** Claude calls `load_sheet`. While it runs, the analyst types a correction. The application adds those words before sending the results message, as a text block following the last `tool_result`:

```json
{
  "role": "user",
  "content": [
    { "type": "tool_result", "tool_use_id": "toolu_01", "content": "1,204 rows loaded" },
    { "type": "text", "text": "Skip the March rows." }
  ]
}
```

A system message would be the wrong place. Following tool results, Claude Sonnet 5.5 and Claude Haiku 5.5 can take a user's words there for a prompt injection and ignore them. A system message is an option for values that come from the operator.

**Round 2.** The application wants a one-time nudge, so it appends a turn-scoped system message after the user message carrying the results, with the beta header `mid-conversation-system-clear-at-2026-08-21`:

```json
{
  "role": "system",
  "clear_at": "next_user_message",
  "content": "Check the column totals before you continue."
}
```

**Round 3.** The next results message holds only `tool_result` blocks, yet it is still a user message, so the API clears the reminder and Claude stops reading it. No new reminder is sent this round, because Claude Sonnet 5.5 can dismiss even the operator's instructions and reminders as injection when they come after every tool result.

**Round 4.** Claude's turn calls `load_sheet` again and also a server tool that has no result yet. The analyst types more, but this results message must consist purely of `tool_result` blocks, so the text waits for the following user message. A turn that used programmatic tool calling has the same restriction.